Tobias builds internal dashboards for a furniture retailer on Claude Enterprise. He wants a panel showing where the company's Claude Plugins are kept, and the administrator has asked him exactly what kind of key to issue.

The panel needs List Plugin Marketplaces, `GET /v1/organizations/plugin_marketplaces`, which lists the marketplaces that Plugins live in. It accepts these credentials:

- an Admin API key with the `read:plugins` scope
- an Admin API key with the `read:org_audit` scope
- a Compliance Access Key with the `read:compliance_org_data` scope

The third option carries a condition: `read:compliance_org_data` is accepted only while the Compliance API is enabled. Tobias can request an Admin API key with `read:plugins` and send it in the header `Authorization: Bearer $ANTHROPIC_API_KEY`. The endpoint is part of the Plugins API, which is limited to Claude Enterprise organizations and unavailable where HIPAA readiness is enabled.